An automation engineer pipes messages into Claude Code from a script, using `claude -p` with `--input-format stream-json`. The script closes stdin after its last message. The Claude Code mod loaded in that run then tries to submit a wrap-up prompt and gets `{ drop: 'the host has ended its input' }`.

That reason means the run is ending and takes no more input. It appears, for example, when stdin closes on a run started with `--input-format stream-json`, or when an Agent SDK application ends its streaming input. Trying again returns the same reason, so the mod should recognize the text and stop making the refused call.

Since this engineer also starts the run, the fix for next time is in the script: keep stdin open until the mod has no more calls to make. An Agent SDK application does the same by leaving its streaming input open.